An application that calls the Claude API with an API key will not find its prompts or Claude's responses among the data available for compliance export, and the same holds for prompts run in Claude Console. Both categories sit outside what the Compliance API includes. The single carve-out is a flagged message, which is returned by the Safety Cases API.